**What may leave the machine: the artifacts of a preserved-thinking diagnosis**

Diagnosing preserved-thinking breaks on the Claude API, where edits to earlier turns invalidate signed `thinking` blocks on models such as Claude Mythos 5.1, produces three kinds of artifact. Each calls for different handling.

The first is the *capture*, a recording of real request bodies. Captures are the most sensitive of the three. They stay out of the repository, or are ignored by version control, and neither they nor an eval set made from them are ever committed. Analysis happens on a machine that may hold the data, and the files are deleted once the work ends.

The second is the output of `prefix_diff.py`, the script that compares consecutive requests. Its attribution lines locate a change by quoting the altered content from the conversation, so this output should not be shared.

The third is the `--json` output of `drop_block_probe.py`, the script that replays captures against the API. This output carries request ids, statuses, entries, headers, digests, token counts and file names, with no message content. After a search for a fragment of your API key or token comes up empty, it is safe to pass on.

Error text receives special treatment in that JSON. When the conversation check itself returns a 400, the probe does not store the server's line. It writes a reconstruction of the error's fixed form, made of the block path, the fixed clause and the first-changed-message diagnostic. All remaining errors shrink to a type and a field path, since API validation messages can repeat values from the request. The unabridged text still appears on the terminal.